A greeting such as `Hello, world!` is what the sample tool returns in the quickstart for MCP tunnels, a research preview on Claude Platform. The Python server behind it is created with `MCPServer("hello-server")`, a class from `mcp.server`, and is started with these transport settings:

```python
mcp.run(transport="streamable-http", host="0.0.0.0", port=9000, stateless_http=True)
```

A single function is decorated with `@mcp.tool()`, and its signature is `hello(name: str = "world") -> str`. All of this code is saved as `hello_server.py`.